An engineer who edits an agent's system prompt or adjusts an environment in Claude Managed Agents is advised to make that change in a version-controlled file. The file then has to be synced, and a person can trigger that manually or a CI pipeline can do it. Agents and environments suit this workflow because they are relatively static resources. The sync command is `ant apply`, part of the `ant` CLI.